`/regulatory-legal:matter-workspace` is the command that invokes the matter-workspace skill in the regulatory-legal plugin of Anthropic's claude-for-legal repository. The skill manages workspaces that separate one client's or engagement's context from others. Its argument hint reads:

```
<new | list | switch | close | none> [slug]
```

The skill's instructions tell Claude to dispatch on the first token of `$ARGUMENTS`, so the first word after the command selects the action. A slug, the short name of a matter, may follow that word.